# Converting MCP tools and prompts across the Anthropic SDKs

An application that runs its own Model Context Protocol (MCP) client receives objects in MCP's types, while the Claude API expects its own. The Anthropic SDK's client-side MCP helpers bridge the two, so a developer who uses an MCP SDK beside the Anthropic SDK writes no manual conversion code.

The tool helper turns MCP tools into Claude API tools. Its output is meant for the tool runner, a component in the SDK's beta namespace that executes tools automatically.

| Language | Tool helper |
| --- | --- |
| Python | `async_mcp_tool(tool, mcp_client)` |
| TypeScript | `mcpTools(tools, mcpClient)` |
| C# | `BetaMcp.ListToolsAsync(mcpClient)` |
| Go | `mcp.NewBetaTools(tools, session)` |
| Java | `BetaMcp.mcpTools(tools, mcpClient)` |
| PHP | `BetaMcp::tools($tools, $mcp)` |
| Ruby | `Anthropic::Mcp.tools(tools, mcp_client)` |

Runner calls follow each language's conventions. Python uses `client.beta.messages.tool_runner()`, TypeScript uses `client.beta.messages.toolRunner()`, and Java uses `client.beta().messages().toolRunner()`. PHP calls `$client->beta->messages->toolRunner()`, C# calls `client.Beta.Messages.ToolRunner()`, and Go calls `client.Beta.Messages.NewToolRunner()`.

A second helper handles prompts. It converts the messages of an MCP prompt into the Claude API message format.

| Language | Prompt message helper |
| --- | --- |
| Python | `mcp_message(message)` |
| TypeScript | `mcpMessages(messages)` |
| C# | `BetaMcp.Messages(messages)` |
| Go | `mcp.ToMessage(message)` |
| Java | `BetaMcp.mcpMessages(messages)` |
| PHP | `BetaMcp::message($message)` |
| Ruby | `Anthropic::Mcp.message(message)` |

The signatures differ in number: Python, Go, PHP and Ruby take a `message`, while TypeScript, C# and Java take `messages`. In Python you therefore map over the prompt, given an async Anthropic `client` and an initialized MCP session `mcp_client`:

```python
from anthropic.lib.tools.mcp import mcp_message

prompt = await mcp_client.get_prompt(name="my-prompt")
response = await client.beta.messages.create(
    model="claude-opus-5-6",
    max_tokens=1024,
    messages=[mcp_message(message) for message in prompt.messages],
)
```